The Terraform commands in the Claude Console's **Connect storage** dialog apply the setup file for Enterprise Frontier Safeguards (beta) customer-owned storage on Amazon S3. They have your values filled in, so run them from the folder where you saved the file, and don't edit the file. Read the plan before you type `yes`, on the first apply and on every later one. If the first plan shows anything to destroy, stop.